**Our logs just showed a Claude API error code that isn't in our switch statement. What should the default branch do?**

Fall back one level: handle the error by its `error.type` or by the HTTP status. That is the right move both when `error.details.error_code` holds a value you don't know and when the code is absent altogether.

Expect this to happen again. The set of error codes can grow, and the API versioning policy also allows new `type` values to appear and the values inside the error objects to expand. A default branch that crashes on anything unfamiliar will eventually break on a valid response. To see every code, look up `ErrorDetails` in the API reference, and add a specific branch if the new cause deserves its own handling.